**addRules vs replaceRules vs removeRules in Claude Code hooks: what's the difference?**

These are three values for the `type` of a permission update entry, which a `PermissionRequest` hook returns in `updatedPermissions` when it allows a request. All three use the same fields: `rules`, `behavior` and `destination`.

- `addRules` adds the listed rules. Its `behavior` is `"allow"`, `"deny"` or `"ask"`.
- `replaceRules` discards every rule of that `behavior` at that `destination` and puts your `rules` in their place.
- `removeRules` deletes the matching rules that have the given `behavior`.

This entry adds one allow rule:

```json
{
  "type": "addRules",
  "rules": [{ "toolName": "Bash", "ruleContent": "npm test" }],
  "behavior": "allow",
  "destination": "localSettings"
}
```

With `replaceRules` as the type, the same entry would overwrite all allow rules at `localSettings`.